Once a user's chat message has reached an application's server, something has to carry it on to Claude on Amazon Bedrock. A question like "Define quantum computing" is sitting on the server, while the model that can answer it is reached through AWS Bedrock. The tool that bridges this gap lives on the same server and sends the request out to AWS Bedrock, and it is called the Bedrock client.